Output that is 39% smaller in tokens translated to roughly 13% lower cost in Anthropic's Claude API tests, with quicker responses and quality intact; the lever was simply asking for shorter answers. A comparable figure, 14%, appeared on each of two model upgrades, along with fewer tool rounds and so faster runs. Quality held in both cases and improved in one. That second saving came from a prompt audit against the current model.